# Worked Example: Counting the Skills in One Session

A team builds a financial analysis agent on Claude Managed Agents (beta `managed-agents-2026-04-01`) with the TypeScript SDK. The question is which skills, the on-demand bundles of expertise an agent draws on, are available in a given session.

**The agent.**

```ts
const agent = await client.beta.agents.create(
  {
    name: "Financial Agent",
    model: "claude-opus-5-6",
    system: "You are a financial analysis agent.",
    skills: [
      { type: "anthropic", skill_id: "xlsx" },
      { type: "custom", skill_id: "skill_abc123", version: "latest" },
    ],
  }
);
```

Two skills are attached here: Anthropic's pre-built `xlsx` skill and a custom skill from the Skills API. Suppose the custom one is named `forecasting`.

**The session.** It runs in a cloud sandbox and starts with two repositories mounted through `github_repository` resources. Repository A contains `.claude/skills/forecasting/SKILL.md` and `.claude/skills/reporting/SKILL.md`. Repository B contains `.claude/skills/reporting/SKILL.md`. The root `.claude/skills` directory of each is scanned at startup.

**Name collisions.** `forecasting` exists as both an attached skill and a repository skill, and `reporting` exists in both repositories. Nothing is dropped. Skills with matching names all stay available, and each one is announced with a path of its own.

**A late arrival.** Partway through, the team adds repository C, which has its own `.claude/skills` directory. It contributes no discovered skills, because repositories added to a running session are not scanned.

**Result.** The agent has five skills available: two attached, two from repository A and one from repository B.